Concrete examples were easy to skip in Jamf's old self-evaluation process, where someone might claim to do thorough code reviews and call it done. Engineers now face follow-up questions: which review, what feedback was given, and what changed as a result. Each competency follows the same pattern of a question about a specific behavior, an answer, and a push for an example, and recently closed Jira tickets can be pulled up for anyone who is stuck. Nick Benyo of Jamf told Anthropic that this is how the team's Claude Cowork skill works.